While designing a wedding-planner assistant, a developer starts writing a small filter so the relay in front of the vendor-booking tools can't be tricked into calling arbitrary internet hosts. MCP tunnels on Claude Platform, currently in research preview, already do this in the proxy, the component that forwards requests to the upstream MCP server.

As protection against server-side request forgery (SSRF), the proxy by default dials only the RFC1918 private ranges:

- `10.0.0.0/8`
- `172.16.0.0/12`
- `192.168.0.0/16`

A vendor-booking server at `192.168.4.20` falls inside the third range and needs no extra configuration. The proxy-to-upstream connection supports IPv4 only, so the server needs an IPv4 address. A hostname that resolves outside those ranges produces the proxy log line `IP validation failed: <ip> is not a private address`.